No minimum size applies when a reconciliation ends with a difference that remains unreconciled. Whatever the amount, the suggested rule is that closing cannot go ahead until the difference is either resolved or documented. The wording, "Cannot close — must resolve or document", comes from the example escalation table in the reconciliation skill, which belongs to the finance plugin in Anthropic's knowledge-work-plugins GitHub repository and presents that table's thresholds as illustrations.